A finance manager already treats one forecasting workbook as highly sensitive, and a new hire asks whether he can open the Claude sidebar in Excel to tidy up its formulas. The manager wants to know if that is a sensible use.

Claude for Excel, the add-in that brings Claude into Excel, is not recommended for models containing highly sensitive or regulated data without proper controls. Her answer depends on whether such controls are in place. It matters that when a user signs in with a Claude account and connects directly to Anthropic, the add-in sends conversations to Anthropic, including the content Claude reads from the workbook and any attached files. One control on Enterprise plans is blocking Microsoft Purview sensitivity labels in Claude, after which Claude does not work with a workbook that has a blocked label.